`extraKnownMarketplaces` in Claude Code managed settings registers a plugin marketplace for developers, but each machine still needs its own git access. For a marketplace on GitHub Enterprise Server (GHES), supported on Team and Enterprise plans, Claude Code clones the repository using whatever git credentials that machine already has. On a machine without credentials, the clone fails and no prompt asks for them. The **Errors** tab of `/plugin` shows the reason.